A client that stops listening for guidance as soon as the advisor's thread finishes can miss it. In Claude Managed Agents (beta; advisors excluded on Amazon Bedrock), a consultation normally shows `session.thread_created` and `session.thread_status_running`, then the advice, then `session.thread_status_idle` (`stop_reason: end_turn`) and `session.thread_status_terminated`. Delivery is not guaranteed to precede those last two, though. The event that actually contains the advisor model's advice, and the one to wait on, is `agent.thread_message_received`.